# Replace, add or merge: manifest keys and default locations in Claude Code plugins

A Claude Code plugin component has a default location, such as `commands/` for commands or `skills/` for skills. When the manifest (`plugin.json`) also sets the component's key, the key relates to that default in one of three ways.

| Behavior | Keys | What loads |
| :- | :- | :- |
| Replace | `commands`, `agents`, `outputStyles`, `workflows`, `experimental.themes`, `experimental.monitors` | What the manifest declares, without the default |
| Add | `skills` | `skills/` and the listed directories alongside it |
| Merge | `hooks`, `mcpServers`, `lspServers` | The default file first, with the manifest's declarations merged into it |

Once `commands` is set, Claude Code no longer scans `commands/`. An author who wants that folder plus another one lists both:

```json
{
  "commands": ["./commands/", "./extras/"]
}
```

Monitors, the plugin's background shell commands, follow the same replacing rule. With no `experimental.monitors` key, Claude Code reads `monitors/monitors.json` if the file is present. Setting the key, either to a `.json` file path or to an inline array of entries, takes the place of that default.

Claude Code flags a replaced folder that is still in the plugin. It loads only the manifest paths, and both `claude plugin list` and the `/plugin` interface show `Default <folder>/ folder is ignored because the manifest sets "<key>"`. The warning doesn't appear when the key names a path within the folder, as `"commands": ["./commands/deploy.md"]` does.

A `skills` entry needs no such care, since Claude Code keeps scanning `skills/` after the key is set.